**I just added a resource function to my MCP server, but typing `@` in my open Claude Code session doesn't list it. What step am I missing?**

That depends on where the MCP server runs. If it runs on your computer, start a new Claude Code session, because Claude Code launches a local MCP server with each session. If the server runs somewhere else, deploy the new code. Once you've done whichever applies, type `@` again. The server's resources, the pieces of data it offers for attaching to messages, show up next to your files, and picking one makes Claude Code attach it to your message.